"A big part of my job now is to keep as many instances of Claude Code busy as possible," said co-founder Simon Last in a customer quote on Anthropic's Claude Code product page. In his account, the tool is moving his team up a level. The team decides what needs to happen and smooths the process, and Claude Code builds and verifies end-to-end.